claude.ai's audit log export produces a downloadable CSV of organization events for owners and primary owners. You find it under **Organization settings**, on the Data and privacy page. It is its own feature, not part of Anthropic's Compliance API, and it comes with three restrictions: the lookback window is capped, CSV download is the only way to get the data, and chat, file, and project content is out of its reach.